October 7, 2026 is the release date of Anthropic's model for high-volume tasks where latency matters, including classification, extraction, and routing. That model is listed as Active (latest) in its lifecycle status. A developer who needs it on the Claude API sets the model ID to `claude-haiku-5-5`, which identifies Claude Haiku 5.5.